**Changing someone's role, and offboarding someone, from Python**

*We had a small reorg. One colleague needs to become a developer in our Anthropic organization, and another has left the company and should lose membership. I'd love to script both instead of clicking around. What do I call?*

Both operations are part of the Admin API, which manages the organization itself. In the Python SDK they sit on `client.beta.organization.users`, and each takes the member's `user_...` ID as the first argument:

```python
# Change a member's role
client.beta.organization.users.update("user_...", role="developer")

# Remove a member
client.beta.organization.users.remove("user_...")
```

Use `update` with the `role` argument for the colleague who is changing jobs, and `remove` for the one who left. To find the IDs, loop over `client.beta.organization.users.list(limit=10)`, which yields each member's `id`, `email` and `role`.